**When Claude Code stays quiet about a newer model version on Google Cloud**

An older pinned model on Google Cloud's Agent Platform (previously Vertex AI) normally draws an update prompt from Claude Code if the project can invoke the newer version, so silence points to how the pin is configured. No prompt appears for pins in the managed settings `env` block. From v2.1.354 on, the same holds for the `env` block of project, local or `--settings` settings. Those versions also skip a pin routed to a region that isn't `global`, the default region or the newer version's region through its `VERTEX_REGION_CLAUDE_*` variable.